Effort, the Messages API control for token spending (`output_config.effort`), is followed more strictly by Claude Opus 4.7 than by Claude Opus 4.6. The difference is strongest at `low` and `medium`. At lower levels, Claude Opus 4.7 scopes its work to what was asked and does not go beyond the request. When its reasoning on a complex problem looks shallow, raise the effort level instead of trying to prompt around the limitation.